**Ran an audit script over all our user profiles and not one has a program status. Hundreds of customers, nothing but `null`. Is the Claude API dropping data?**

That pattern has an ordinary explanation. When Anthropic hasn't enabled programs for your organization, each key in the `programs` field is `null` on your user profiles, the records that identify your end customers to Anthropic. The keys themselves, such as `cyber` and `efs` (Enterprise Frontier Safeguards), still show up, because all user profiles have all of them.

Read `null` narrowly: Anthropic has no status to report for that program. It differs from a rejection, which arrives as an object whose `status` is `rejected`. An object can also say `pending`, or `active` when the program applies to the user profile.